**Finance is asking: will our bill go up if we start showing thinking summaries to customers?**

No. On the Claude Messages API, setting `display` to `"summarized"` changes what comes back in each thinking block, and the cost is the same with or without it. These two settings carry the same thinking charge:

```python
thinking={"type": "adaptive"}
thinking={"type": "adaptive", "display": "summarized"}
```

You are already paying for the reasoning. All thinking, the work Claude does before it answers, is billed as output tokens whether you see it or not. Hiding the summary therefore saves nothing, and showing it adds nothing. If finance wants the thinking spend reduced, lower effort, the setting for how readily and how deeply Claude thinks, on requests that are routine.